A team lead asked Yuki for an activity feed with lines like "task 7 moved from one state to another." Yuki began refetching each task after every edit and comparing copies.

The TypeScript Agent SDK's `TaskUpdate` tool already reports the difference. Its `TaskUpdateOutput` has `success`, `taskId` and `updatedFields`, an array naming the fields that changed. Two members are optional: `error`, and `statusChange`, an object holding `from` and `to`.

```typescript
function feedLine(out: TaskUpdateOutput): string {
  if (!out.success) return `${out.taskId} failed: ${out.error ?? "unknown"}`;
  if (out.statusChange)
    return `${out.taskId}: ${out.statusChange.from} -> ${out.statusChange.to}`;
  return `${out.taskId} changed ${out.updatedFields.join(", ")}`;
}
```

Model choice matters for availability. Starting with Claude Code v2.1.268, bundled from SDK v0.3.268, `TaskUpdate` is on by default only for Claude Opus 4.7, Claude Sonnet 4.6, Claude Haiku 4.5 and earlier models, and every other model needs an opt-in.